**`repository_not_available` in the Claude Tag organization API (beta)**

`repository_not_available` is the error code that Anthropic's beta Claude Tag organization API returns, with HTTP status 400, when an added entry names nothing available to the organization. Its details arrive as a `BetaRepositoryNotAvailableErrorDetails` object. Besides `error_code`, the object has a field called `repositories`, an array of strings that contains each such entry exactly as the request sent it and in the order sent.

```
details: BetaRepositoryNotAvailableErrorDetails
  error_code: "repository_not_available"
  repositories: array of string
```